Creating the new service account can fail during a forced replacement in the Anthropic Terraform provider because of the order of operations. The new account is created first and the old one is archived afterward, so for a moment both would be unarchived under one name, which isn't allowed. Giving the new account a different `name` in that apply resolves the clash. This ordering occurs when the `anthropic_service_account` resource has `create_before_destroy`.